Encrypting an Amazon S3 customer-owned storage bucket with a different KMS key takes more than editing the bucket's default encryption. Under Enterprise Frontier Safeguards (beta, Claude Platform), if you built the IAM roles with your own tooling, that edit is the fourth of five steps. Before it come role permissions for the new key (second) and an update to the new key's policy (third). After it, you register and activate the bucket once more. The first step is deleting the bucket's existing Admin API registration, called External Storage.